The board of a mentoring nonprofit has proposed involving parents next year. Priya, the operations lead, has been sketching extra boxes on a whiteboard, trying to work out what the addition does to the program's logic.

If Claude has drawn the program's theory of change in chat (its causal chain from inputs to impact, with clickable arrows), she can describe the change in the same conversation:

```
Redraw this with a family engagement component added alongside the mentoring. What new assumptions does that introduce, and does it change any of the existing arrows?
```

Claude redraws the chain with the new component slotted in. It surfaces the assumptions the change has just introduced alongside the ones the program already had, so Priya can see old and new together before the board decides.